**The deploy guide for Claude Platform MCP tunnels has tabs about "programmatic access", but I'm editing Helm values. Which setting matches which tab?**

The value is `setup.enabled`, and it selects how credentials reach the tunnel containers.

| Helm value | Chart name | Tab label | Also called |
| --- | --- | --- | --- |
| `setup.enabled: true` (default) | Managed mode | With programmatic access | the programmatic flow |
| `setup.enabled: false` | External mode | Without programmatic access | the manual flow |

In Managed mode the setup component provisions the tunnel token and server certificate for you, which requires a Workload Identity Federation rule with the `workspace:manage_tunnels` scope. In External mode you supply both yourself as secrets. MCP tunnels on Claude Platform are a research preview feature.